`pi_finding_get` and `pi_findings_list` are the two findings tools in the Pi Security plugin for Claude. The same plugin also has four gatekeeper tools, two named for issues and two named for pull requests (abbreviated `pr` and `prs`):

```
pi_gatekeeper_issue_get
pi_gatekeeper_issues_list
pi_gatekeeper_pr_get
pi_gatekeeper_prs_list
```

All six appear in the tool list on Pi Security's page in the Claude marketplace.